**I moved our transparency log verifier to a new host and it now quits with status 2. Should I page security?**

Look at your setup instead. For `axt-verify`, which checks the beta Access Transparency transparency log, exit status `2` is a usage or configuration error, distinct from the verification failure reported as `1`. Work through the four causes:

- A flag is missing or malformed.
- `ANTHROPIC_COMPLIANCE_ACCESS_KEY` isn't set. The tool reads the Compliance Access Key only from this environment variable.
- The API rejected the key with `401` or `403` before any checkpoint (the log's signed statement of its contents) had verified.
- The state file is unreadable, or it belongs to another origin, which means another organization's log.

After a migration, start by confirming the environment variable and the `--state` path.